**Approving or rejecting a `.mcp.json` server before trusting the folder**

Sometimes a project's MCP (Model Context Protocol) server needs approval in Claude Code before anyone has accepted the workspace trust dialog for that folder. An approval committed to the repository's `.claude/settings.json` won't do it. Put the approval in the user file `~/.claude/settings.json`, in managed settings, or in settings supplied through `--settings`, all of which count in an untrusted folder. Blocking a server has no such restriction on location, since Claude Code honors an entry from any settings file when it appears under `disabledMcpjsonServers`.